**Where does Claude Opus 4.5 land if I rank it against today's Claude models by price?**

Second from the top. These are base prices per million tokens (MTok), input first and output second:

| Model | Input / output |
| :---- | :---- |
| Claude Fable 5.2 | $8 / $40 |
| Claude Opus 4.5 (deprecated) | $5 / $25 |
| Claude Opus 5.6 | $4 / $20 |
| Claude Sonnet 5.6 | $2 / $10 |
| Claude Haiku 5.5 | From $0.10 / $0.50 |

Claude Fable 5.2 is the only current model priced above Claude Opus 4.5. The recommended replacement, Claude Opus 5.6, charges $1 less per million input tokens and $5 less per million output tokens. The Haiku figure is a starting price.